**Q: I archived a couple of memory stores last week, and now they don't show up when I read the memory store list through the Anthropic Terraform provider. How do I see them again?**

The `anthropic_beta_memory_stores` data source leaves archived memory stores out by default. Its optional Boolean argument `include_archived` defaults to `false`, which excludes them. Set it to `true` to have archived stores included in the results:

```hcl
data "anthropic_beta_memory_stores" "with_archived" {
  include_archived = true
}
```

To tell the two kinds apart in `items`, the read-only list of results, check `archived_at`. It holds the RFC 3339 time of archiving for an archived store and is `null` for a store that hasn't been archived. The provider is in public beta.